# Troubleshooting: `ant apply` exits with `refusing to apply`

**Symptom.** You run `ant apply`, the `ant` CLI command that syncs Claude API resources with files in your repository. The plan ends with `This plan cannot be applied:` followed by a reason, and the command exits with `refusing to apply`.

**Cause 1: a change made outside the files.** Someone edited, archived or deleted a managed resource elsewhere, in the Claude Console for example. Passing `--force` overwrites the outside edit, or creates a replacement resource.

**Cause 2: a deployment was paused or unpaused.** Either action counts as an outside edit. No person has to be involved: the automatic pause that follows a failed run counts too. `--force` clears this refusal, but the deployment is not unpaused by it.

**Cause 3: an older CLI version.** Some older versions refuse a deployment that nobody touched, because they take the `async_tools` field in the deployment response for an edit. Updating to CLI version 2.18.0 or later avoids this. The update does not remove cause 2. From 2.18.0 on, a deployment that was paused or unpaused since its last apply is refused, even when the server did the pausing after a failed run.

**Resolution.**

1. Read the reason printed after `This plan cannot be applied:`.
2. If the refused resource is an unedited deployment and your CLI is older than 2.18.0, update the CLI.
3. Confirm that nobody made other changes to your resources, since `--force` overwrites those as well.
4. Pass the flag for this one apply:

```bash
ant apply --force
```

Repeat the check in step 3 every time the refusal returns, and leave `--force` off later runs.